**Claude Code plugins that refresh without the auto-update pass**

Some Claude Code plugins come from a directory that a command prints, and that output is only a snapshot of the tool's state at that moment. To keep it current, Claude Code repeats the command on each install or update. Unless `CLAUDE_CODE_DISABLE_NONESSENTIAL_TRAFFIC` is set, it also repeats it in the background once per session soon after start for every such enabled plugin, and at startup or `/reload-plugins` if an enabled plugin's installed version is absent from the cache. This schedule belongs to plugins whose marketplace entry has a `command` source.